**Does the plugin eval JSON record what the suite cost, how long it took, and which version ran it? And is the cost my actual bill?**

Three fields in the `claude plugin eval` JSON result cover this. `costUsd` is the cost, `durationSeconds` is the wall-clock time in seconds, and `claudeVersion` is the Claude Code version that ran the suite.

Read `costUsd` as an estimate rather than an invoice. It is calculated at list price and includes judge calls, the model calls made by judge-scored graders. The calls themselves use your credentials, so they count against your plan's usage limits or your API bill.